**Q: Paddle plugin for Claude: any reporting?**

Reporting is included. The Paddle listing on the Claude marketplace says that an agent can "Generate reports and analyze revenue, refunds, and transaction patterns" once it has connected to the Paddle MCP server. That server is the remote, hosted service through which the agent reads Paddle account data, and the connection runs over HTTPS. The listing names three subjects of analysis: revenue, refunds, and transaction patterns. A request for a report on refunds in a Paddle account would fall within that description, as would a request to analyze the account's revenue.